**Q: Updating a Claude Tag channel: fields I omit are left alone, yes?**

Yes. The Update Slack Channel endpoint in the Claude API beta, POST `/v1/organizations/claude_tag/slack_channels/{id}`, makes a partial update, so a setting left out of the request is unchanged. Sending a setting as null is different from omitting it: null clears the setting, and the channel then inherits it. The values in one request are stored together or not at all, because if any value is refused, no setting in the request is stored. A group direct message takes no settings, and an update to one returns 400.